At a language school, a tutor coordinator wants to record when each student arrived at and left an online class held on Zoom. Her nephew, who is building the attendance sheet, asks what information comes back for each person.

The partner-built Zoom plugin for Claude, in the GitHub repository anthropics/knowledge-work-plugins, answers this in its REST API Reports reference. Its example response for the Zoom Meeting Participants Report (`GET /report/meetings/{meetingId}/participants`) is:

```json
{
  "participants": [
    {
      "id": "user_id",
      "name": "User Name",
      "user_email": "user@example.com",
      "join_time": "2024-01-15T10:00:00Z",
      "leave_time": "2024-01-15T11:00:00Z",
      "duration": 3600
    }
  ]
}
```

The report returns a `participants` array, and each entry in the example has `id`, `name`, `user_email`, `join_time`, `leave_time` and `duration`. These values are sample data. For the attendance sheet, he reads `name` to label each row and `join_time` and `leave_time` for arrival and departure.